A bookkeeper for a small gaming studio notices that several wallets hold tokens with no acquisition cost next to them and wonders what went wrong. According to the tres-cost-basis skill, part of the TRES Finance plugin for Claude Code, an asset that has a balance but no calculated cost basis usually has one of three causes: missing fiat values, no transactions, or being an unverified or spam asset.

The skill has Claude list these assets apart from the costed ones, under a clear heading such as "Assets without cost basis data:". The suggested explanation says they typically have missing fiat prices that need to be resolved before cost basis can be computed. Each row shows Asset, Wallet, Holdings and a note on the likely cause, for example spam token, NFT or missing fiat. That note gives the bookkeeper a starting point for each token.